**Q: My weights add up to 95 and one cell is blank. I gather the trade-study-report skill will flag both instead of quietly patching them. True?**

True. When the weights in a trade study matrix don't sum to 100, the trade-study-report skill in the Claude for Manufacturing plugin reports the problem and does not normalize them silently. When an option is unscored on a criterion, it reports the gap and never imputes a score, meaning it does not fill the cell with a guessed value. The skill treats an unscored cell as "a finding, not a zero." Both checks happen in Step 1, when the matrix is loaded.